A hobbyist named Farid hosts a public MCP server for bus-delay alerts with no sign-in. He wants to let anyone register a URL and have alerts POSTed to it.

Webhook delivery in the MCP Events Extension (SEP-3415, created 2026-10-05, status Final) does not allow that anonymously: a webhook subscription requires an authenticated principal, the same MCP identity that authorization uses for tools. The reason is how subscriptions are identified. Identity is the tuple `(principal, delivery.url, name, arguments)`, and the authenticated principal is what keeps other tenants from guessing it. Without authentication, anyone could unsubscribe another tenant or rotate its secret.

Farid therefore has to authenticate callers before accepting `events/subscribe`. He can also leave webhook out, because delivery modes are advertised per event type and none of poll, push or webhook is mandatory.